# Go or no-go: four organizations ask to start CMEK

Four teams want customer-managed encryption keys (CMEK) and plan to use the Claude Platform on AWS procedure, which creates an AWS KMS key in the customer's AWS account and attaches it to a workspace. Here is how each request is assessed.

**Team one** opens the Claude Console and finds no **Account managed by AWS** label in the sidebar. This procedure isn't theirs. They should follow "Set up CMEK with AWS KMS".

**Team two** sees the label and has CMEK turned on for the organization. Their engineer can call `kms:CreateKey` and `kms:PutKeyPolicy` in the AWS account that hosts the organization, but doesn't hold the **Admin** role in the Claude Console. That is a no-go until the role is granted, because all three conditions are prerequisites.

**Team three** meets those conditions and has the Compliance API on, but Anthropic hasn't yet approved the organization for Access Transparency. They should wait. Unless both are in place, Anthropic can refuse to attach the key.

**Team four** clears everything above and proposes the Default Workspace as the target. The Default Workspace is ruled out, and so is any workspace that already has a key attached. Their fallback is an older workspace with no key. It qualifies, but the data already in it would stay under Anthropic's key, which is why a new workspace is preferred. They create one.

One check remains for team four before they get a go: the IAM principal they sign in with needs its own permissions to sign in, add the key, view keys and attach the key.